A small business owner collects details about a prospective job however they can between jobs: a call transcript, a voice memo recorded in a truck, site photos, a set of drawings, or a customer's request for proposals (RFP). None of these forms is to be handled as second-rate material, and each is an ordinary starting point. That stance comes from the discovery extraction reference of the proposal-builder skill, which ships in Anthropic's Small Business plugin in the GitHub repository anthropics/knowledge-work-plugins.